**Decision guide: where to begin, by type of codebase**

Louis Claxton, Reshmi Krishna and Bernard Park, in Anthropic's article "The path to an AI-native SDLC: where and how to start," give different starting advice for Claude Code depending on what kind of code a team owns. SDLC stands for software development lifecycle.

**If the app is modern and the team changes it often:** have Claude read the repo and draft a map of it. That map should describe the code's main areas, the way to build and test each one, the conventions the team follows, and common problems for new engineers. The draft goes to the repo owner, who corrects it and merges it for use in later steps.

**If the app is legacy, or the code lives in a monorepo:** do not assume that a map is sufficient, because the authors warn that it may not be enough. Keep technical and non-technical documentation current, and store it where Claude can reach it, such as a wiki. It can include API documentation, business rules and logic, and how key workflows run.

**If the monorepo is very large:** Claude Code will work on it, the authors say, though the setup needs more care as the repo grows. Choose one package or subsystem first. Launching Claude from that directory makes it load two instruction files, the local CLAUDE.md and the shared root file.

**If the codebase is decades old:** the authors call this "the hardest case we see." Leave the most fragile system alone at the start and take a small task instead, such as test coverage, on-call triage or one migration. Their guide to preparing for AI-driven code modernization covers the larger job.